`client.files.download(fileId)` fetches a file's content from the Claude Files API, but its promise resolves to a response object and not to the bytes themselves. Reading the content takes a second awaited step, `response.arrayBuffer()`. This applies to the Anthropic TypeScript SDK, version 0.119.0 or later, where the call is made with no beta header.

```typescript
const response = await client.files.download("file_011CNha8iCJcU1wXNR6q4V8w");
const bytes = await response.arrayBuffer();
```